**Delay, pause and retry: three ways the server holds script work**

Async tools (Claude Managed Agents, beta) let the server hold work back in three ways.

- **Delay:** a call can be put off while other calls run or wait on you. The same can happen while the agent responds, lists the thread's scripts, or ends one of them.
- **Pause:** scripts can be paused while the agent has a lot of unread output.
- **Retry:** when your organization's sessions hit a rate limit, the server retries the script's call later. Until that retry, the thread does nothing else.